**My old `coordinator` config listed one thing: an advisor. No workers. What should the migrated block look like?**

Carry the advisor over and switch off both kinds of delegation. A Claude Managed Agents (beta) agent whose only `coordinator` entry was an advisor does its own work and merely consults the advisor model mid-turn. When you move it to `multiagent_20261001`, set `subagents` and `workflows` both to `{"type": "disabled"}`. In Python, with `advisor_model` holding the advisor's model:

```python
multiagent={
    "type": "multiagent_20261001",
    "advisor": {"type": "enabled", "model": advisor_model},
    "subagents": {"type": "disabled"},
    "workflows": {"type": "disabled"},
}
```

Write the `workflows` line out, since dynamic workflows (background runs of many agents) default to enabled on this type. Send the complete block in one `agents.update()` call. On the new type the advisor has its own `advisor` member and isn't a roster entry.